A doctoral student is comparing how Lithuanian courts and European courts have treated the same legal question. He is tired of searching each court and each body of law separately, and he asks whether one tool used with Claude covers both levels.

The Vasara plugin for Claude covers both. On the legislative side, it searches Lithuanian national legislation along with EU regulations and directives. On the judicial side, it searches case law from five courts: the Constitutional Court, the Supreme Court, the Supreme Administrative Court, the CJEU and the ECtHR. His comparison can therefore draw on national statutes, EU acts, national judgments and European judgments through the same plugin. He adds Vasara from its Claude marketplace listing and signs in with a free or paid Vasara account, which the plugin requires.